**On-call runbook: classifying errors from a Go service that calls the Claude API**

An error from the Anthropic Go SDK either came from the API or didn't, and its type tells you which. Use `errors.As` to test each case. In this handler, `params` is an `anthropic.MessageNewParams` value and `ctx` is the call's context:

```go
_, err := client.Messages.New(ctx, params)
if err != nil {
	var apierr *anthropic.Error
	var urlerr *url.Error
	switch {
	case errors.As(err, &apierr):
		println("Status:", apierr.StatusCode, "Request ID:", apierr.RequestID)
		println(string(apierr.DumpRequest(true)))
		println(string(apierr.DumpResponse(true)))
	case errors.As(err, &urlerr):
		println("transport failure:", urlerr.Error())
	default:
		println(err.Error())
	}
}
```

**First branch: the API answered with a non-success status.** The SDK returns `*anthropic.Error`, which bundles the `StatusCode`, the `*http.Request` and `*http.Response`, and the error body's JSON, held much like other SDK response objects. `DumpRequest(true)` and `DumpResponse(true)` give the serialized HTTP request and response. Record `RequestID`, which comes from the response headers, before contacting Anthropic support.

**Second branch: the failure didn't come from the API.** Such errors have types other than `*anthropic.Error`. A failure to connect, for example, is found as a `*url.Error`, which might wrap a `*net.OpError`. Another `errors.As` call can look for that inner error, but it isn't always there.

**If only a log line survives.** For an error status, the text of `err.Error()` includes the status code and any request ID, so a service that logged just that string still left both details.